A bakery chain already operates a server for its loyalty program. It wants the cake-ordering assistant in its iPhone app to reach Claude Sonnet 5 through that server, with no key on the phones.

The `.proxied` authentication mode fits. It belongs to Claude for Foundation Models, the Swift package (beta, for the OS 27 betas) that plugs Claude into Apple's Foundation Models framework.

```swift
ClaudeLanguageModel(
  name: .sonnet5,
  auth: .proxied(headers: ["X-App-Token": "..."]),
  baseURL: URL(string: "https://api.example.com/claude")!
)
```

The relay at `baseURL` receives standard Messages API requests. The `headers` accompany every request, so the relay can inspect `X-App-Token` to authorize the caller; pass `[:]` when it needs none. The relay then attaches either a Workload Identity Federation access token or a Developer API key as `Authorization: Bearer <credential>` and forwards the request to `https://api.anthropic.com`. Because the credential is added server-side, the app ships without one.